A plugin goes in unscanned, a pull request receives no automated review from Code Review, and changing organization settings fails to bring up the Claude Security beta. These three symptoms share a cause on Claude Enterprise: the organization encrypts its data with a customer-managed encryption key (CMEK). Under CMEK an admin has no way to enable skill and plugin security scanning, so skills install unscanned as well.